Files that Claude gives a user in the unified Claude experience follow a general rule with two exceptions. Almost all of them are deleted together with the chat. A file that another chat or project in the organization uses is kept, and files that Claude gave before October 8, 2026, can remain regardless of how the chat is deleted. For Claude Enterprise organizations, the Compliance API has no endpoint that lists the remaining files by chat once that chat is deleted.